HIPAA readiness requires a Business Associate Agreement (BAA) with Anthropic. That agreement has a consequence for Enterprise Frontier Safeguards (EFS, in beta): it rules EFS out on two platforms other than Claude Platform on AWS. On Claude Platform on AWS itself, a BAA on its own doesn't block EFS, although an organization with HIPAA readiness turned on can't get EFS.